# Loud and quiet failures when async tools meet other features

Async tools let an application on the Claude Messages API answer a slow tool call with a running result (`status: "running"`), send the outcome afterward as a late result, and declare a wait tool that Claude calls when it has nothing else to do or say until a result arrives. Some combinations with other features are rejected outright. Others are accepted and behave in a way that code has to anticipate.

## Rejected requests

A request returns a 400 error in these cases:

- It sets `compaction` (compaction on demand) while `messages` has a running or late result, even if all calls are over.
- It has the wait tool, a running result or a late result, and a model listed in `fallbacks` or the advisor tool's `model` lacks async tool support.
- It has a running or late result, and the wait tool isn't available after the last message.

Batch processing reports the problem differently: a batched request with the wait tool or `status` ends with an `errored` result.

## Accepted requests with consequences

With `fallbacks: "default"`, a request that has the wait tool, a running result or a late result isn't rejected over unsupported fallback models. The API passes over them, and when none is left for the refusal's category, the refusal stands. A model that the application falls back to on the client side must also support async tools.

Structured outputs work, but Claude can end its turn while a call is running, so well-formed JSON isn't always the final answer. A schema field that says whether the work has finished settles the question, as does a check of the application's own running calls.

Withdrawing a tool with a `tool_removal` block doesn't close its call, which still accepts late results. A custom tool that a `tool_addition` block defines can have async calls too.